A model switch or a top-level `effort` change restarts the Claude API prompt cache, so it is best made where the cache is already going to break. Two points qualify: the first request after a compaction of the conversation history, and the gap between conversations. The request that triggers the compaction is not one of them; the change belongs on the request that follows it.